**Which AI pilots does Anthropic suggest for retailers? Short list, please.**

Anthropic's Enterprise AI Transformation Guide for Retail names three strategic pilot projects that it says deliver rapid value:

1. Demand forecasting and inventory optimization, in which systems generate inventory recommendations that human buyers and planners review.
2. AI-powered customer service and support, in which virtual assistants answer routine inquiries and complex issues go to human agents.
3. AI-powered content generation and marketing optimization, in which systems write material such as product descriptions and email campaigns that people review before publishing.

The guide stresses speed because, unlike some industries with long development cycles, retail demands fast results.